Claude Opus 4.8 has no fast mode, and it answers a Messages API request containing `speed: "fast"` with an error. This matters to applications that run fast mode on Claude Fable 5.2, which supports it, while still sending some calls to the older model. Every request addressed to `claude-opus-4-8`, retries included, has to leave `speed` out. In Python, the field can be stripped from a request dictionary when the model changes:

```python
params["model"] = "claude-opus-4-8"
params.pop("speed", None)
```